**The `x-stainless-helper` header**

`x-stainless-helper` is the helper telemetry header in the Anthropic Python SDK. Its values come from a function that takes a tag:

```python
helper_header("<tag>")
```

The function's `StainlessHelperHeaderValue` Literal is shared with the other SDKs. Header layers are combined with `merge_headers`, which appends helper tags instead of overwriting them. The SDK's CLAUDE.md contributor guide says new tags are hyphenated lowercase, and it forbids renaming an existing tag because telemetry matches on it.